**Q: How did a customer get the same email twice? Our Managed Agents client (C#) only runs custom tool calls that have no result in the event history.**

That rule isn't sufficient. Picture the sequence: your tool sends the email, the connection drops, and the result never reaches the session. After you reconnect, the history shows a call without a result, exactly as it would for a call that nobody has started. Your client sees a waiting call and sends the email again.

A Claude Managed Agents client has to start each tool call at most once, and the history can't enforce that by itself. Keep your own record in storage that outlives the client: the call's ID before the tool starts, and its output before you send the result. Check that record before running anything.